**Decision guide: should you change your Claude Pro plan to annual billing?**

Subscribers on monthly Claude Pro billing often weigh a few questions before moving to the annual option.

**Is there a financial reason to switch?**
Yes. Paying for the Pro plan annually instead of monthly saves money on the subscription.

**Can I see the cost before I commit?**
You can. Once you choose "Get Pro annual plan" on the upgrade page, the following screen presents the annual price for review. The "Confirm subscription" click comes only after that review.

**Should I wait until my current month ends so that I don't lose paid time?**
Waiting is not needed to keep the value of that time. Whatever is unused on your current monthly subscription is automatically applied as a credit on the first annual invoice.

**Will I still be able to cancel?**
A subscriber who has moved to annual billing can cancel the subscription at any time, and the place to do so is the billing settings.

Taken together, annual billing suits a Pro subscriber who wants to pay less for the plan. That person can check the price first, switch in the middle of a monthly period with the leftover time credited, and keep the ability to cancel from the billing settings.